Prompt cache reads have no single price across Claude models. Each model charges a percentage of its own base input price:

| Share of base input price | Models |
| :-- | :-- |
| 2.5% | Claude Fable 5.1, Fable 5.2, Mythos 5.1, Mythos 5.2 |
| 5% | Claude Opus 5.5, Opus 5.6, Sonnet 5.5, Sonnet 5.6 |
| 10% | Other Claude models |

On Claude Opus 5.5, for example, 5% of the $4 per million token input price gives $0.20 per million tokens read.